**Q: If I set up a Zapier automation through Claude, it stops once I close the conversation, right?**

No. According to the listing for the Zapier connector in the Claude marketplace, Zaps keep running after the chat ends. A Zap is Zapier's name for an automation. The listing gives three ways a Zap can start: an event trigger, a schedule, or a webhook. An event trigger is something happening in a connected app, for example a new Shopify order or a new row in Google Sheets. Whichever of the three you pick, the automation does not depend on the Claude conversation staying open.